**Q: Go and Claude, two gaps in my program: getting my question into the request, and getting the answer onto the screen. Which SDK helpers cover those?**

Going in, the Anthropic Go SDK gives you two helpers that nest. `anthropic.NewTextBlock("...")` turns your string into a text block. `anthropic.NewUserMessage(...)` wraps that block as a user turn, which goes into the `[]anthropic.MessageParam` slice assigned to the `Messages` field of `anthropic.MessageNewParams`:

```go
Messages: []anthropic.MessageParam{
	anthropic.NewUserMessage(anthropic.NewTextBlock("How do tides work?")),
},
```

Coming out, the message that `client.Messages.New` returns holds its reply as blocks in `message.Content`. The Claude API quickstart ranges over them, calls `AsAny()` on each one, asserts the result to `anthropic.TextBlock`, and prints only when `ok` is true:

```go
for _, block := range message.Content {
	if textBlock, ok := block.AsAny().(anthropic.TextBlock); ok {
		fmt.Println(textBlock.Text)
	}
}
```